**Apollo went straight to Claude when it added AI writing, didn't it?**

No. Anthropic's customer story about Apollo, the sales engagement platform, says that Apollo first experimented with other AI models and that those early experiments fell short. The problem was writing quality, which was not good enough for Apollo's users, who "don't want to spend all day thinking about outbound." Tyler Phillips, AI Product Lead at Apollo, said of the capabilities that competing providers offered that "the technology can be very powerful, but it's not very accessible." Apollo arrived at Claude 3.5 Haiku through a blind test of models that Phillips designed.